**No-token recovery options: when they apply**

The no-token recovery options in Resumable Messages, a beta on Claude Platform, are retry, start again, and ask Claude to continue. Both of two conditions must hold for them to fit: the turn is unfinished, and the developer has no resumption token that can be used. A stop reason of `end_turn` or `tool_use` is handled differently, through the steps that belong to those stop reasons.